A code review on the eval runner for a Claude-powered farm irrigation advisor raises a question. The project contains `trajectory/scores.tsv`, yet no line in the runner writes to it. The reviewer files a ticket to add one.

The ticket should be closed. In eval hill-climbing (changing a Claude-powered app round by round and re-scoring it on a fixed eval), the runner's outputs go in the round's `vN/` directory: per-case results in `results.jsonl`, the aggregate in `summary.json`, and transcripts in `traces/<id>_rep<k>.json`. The report builder regenerates `trajectory/scores.tsv` from those files, and this holds for both the full builder and the lite one. The runner does not write it. If the newest round is missing from the table, the step to take is running the report builder, not changing the runner.